# The resume loop as a state machine

A client for Resumable Messages (beta, `resumption-2026-10-08`) can be modeled with three states. The feature lets a Claude turn pause and continue across requests by means of a resumption token.

**RESUMING.** The client stays here while `stop_details.resumption` is present with the type `available`. Anything else moves it on, including a missing field, which is what `end_turn` and `tool_use` produce.

**DECIDING.** With resuming over, `stop_reason` picks the path. Six values lead to their own handling: `tool_use`, `refusal`, `model_context_window_exceeded`, `max_tokens`, `server_timeout` and `pause_turn`. The last three belong on that list because they can arrive with no token.

**ENDED.** A value such as `end_turn` closes the turn. The final `content` is appended to the one `assistant` message that holds the earlier blocks, and the next `user` message travels without a token. The rare `schema_enforcement_failed` case is the exception: discard that response and run none of its tool calls.

This Python SDK fragment shows the step out of ENDED for Claude Opus 5.6. `blocks` holds the complete blocks of the paused responses, and `last` is a final response that stopped at `end_turn` and wasn't discarded.

```python
blocks.extend(last.content)
messages = [
    {"role": "user", "content": "Write a long guide to Git branching."},
    {"role": "assistant", "content": blocks},
    {"role": "user", "content": "Add a one-page cheat sheet."},
]

with client.beta.messages.stream(
    model="claude-opus-5-6",
    max_tokens=32768,
    messages=messages,
    resumption={"type": "enabled"},  # no token
    betas=["resumption-2026-10-08"],
) as stream:
    response = stream.get_final_message()
```